A TypeScript project that needs to call the Claude API takes two setup steps: install Anthropic's SDK from npm, then bring its client class into the file that makes requests. The class arrives as a default import, written without braces. Both the install command and the import statement use the same package name, `@anthropic-ai/sdk`.

```typescript
// Shell: npm install @anthropic-ai/sdk
import Anthropic from "@anthropic-ai/sdk";
```